**`pausing`: commands can still finish, and even start**

`pausing` is the status an agent shows on a self-hosted Claude Managed Agents server before it reaches `paused`. During it, any worker can start a queued command or file write, including one that the session history marks as interrupted. Commands already running depend on the worker. The release's sandbox images usually end them at once, or within about 30 seconds if the worker still responds, while other workers can run them to completion. Stop the sandbox, then check whether the last tool calls took effect.